Once a week, a dairy farm's PHP dashboard asks Claude for a long herd report over a patchy rural connection. That one call should be attempted more times than the quick lookups elsewhere in the app, and the developer was about to wrap it in a hand-written loop.

The Claude API PHP SDK already retries. The count is the `'maxRetries'` key inside `requestOptions:`, and it defaults to 2. It isn't a named argument: `new Client()` has no `maxRetries:` argument, and no `timeout:` argument either. `requestOptions:` can be set once on the client, or for a single request on `create()` and the other methods:

```php
use Anthropic\Client;

$client = new Client(requestOptions: ['maxRetries' => 2]);

$report = $client->messages->create(
    model: 'claude-opus-5-6',
    maxTokens: 1024,
    messages: [['role' => 'user', 'content' => 'Summarize this week.']],
    requestOptions: ['maxRetries' => 4],
);
```

Only the weekly report receives the higher count.